# Worked example: recovering a C# tutoring session that went off track

A C# tutoring app runs each session on a message thread (beta, header `message-threads-2026-08-12`) through the SDK helper. The thread keeps the conversation on the server, so each turn sends only what is new. After twelve turns, the instructor wants the session restarted from turn eight.

**Step 1: look at the state.** `thread.Messages` gives the full conversation, and `thread.PreviousMessageID` shows the response `id` the next turn would continue from.

**Step 2: pick the copy method.** The helper offers `thread.Fork()` and `thread.Params`. A fork reproduces the conversation, fields, and request options as they stand, with all twelve turns. The params can be edited first, so they suit this job: cut `messages` back to eight turns and pass the result to the method that creates a helper.

**Step 3: check two details.** The app marked several messages with `cache_control`. A thread started from the params sends those breakpoints as given, and the limit is 4, so the extras must be removed. The C# params also omit the request options, which have to be supplied again.

**Step 4: stage a note.** `thread.Append(...)` on the new helper adds the instructor's message without sending it.

**Step 5: stream the next turn.** `thread.SendStreaming(...)` sends the request only when reading starts. When the stream has been read to its end, `thread.LastMessage` holds the response. If the turn is refused, `LastMessage` returns nothing here, because this is the new thread's first turn; on a later turn it would return the previous response. The app reads refusals from the stream's events.